**A config template writes `[]` for the trivia writer**

Pub quiz questions can come from anywhere, so a trivia generator should search without a site list. Its config template fills every unused list with `[]`, and agent creation fails with a 400 `invalid_request_error` that includes:

`allowed_domains: Empty list of domains is ambiguous. Provide at least one domain or null.`

In Claude Managed Agents, `allowed_domains` and `blocked_domains` on `web_search` and `web_fetch` cannot be empty. To apply no per-tool restriction, omit the field or send `null`. This Python call omits it:

```python
client = Anthropic()

agent = client.beta.agents.create(
    name="Quiz Writer",
    model="claude-opus-5-6",
    tools=[
        {
            "type": "agent_toolset_20260401",
            "configs": [{"name": "web_search"}],
        }
    ],
)
```

Other limits stay in force: the organization's settings on the Claude Console **Capabilities** page, and `allowed_hosts` in a cloud environment with `limited` networking.